A beta header on the Claude API is a means of early access: it opens up experimental features and new model capabilities that are not yet part of the standard API. One example is `managed-agents-2026-04-01`. It is the header required for Claude Managed Agents webhooks, a beta feature on every model that notifies a developer's endpoint when major events occur, such as a session terminating.